**`CLAUDE_CODE_TOOL_MEMORY_CGROUP_EXCLUDE`**

`CLAUDE_CODE_TOOL_MEMORY_CGROUP_EXCLUDE` (Claude Code v2.1.246 or later) lists, comma-separated, the process kinds exempt from the `CLAUDE_CODE_TOOL_MEMORY_LIMIT` cap on Linux and WSL. Every kind left off the list is capped, though permission-gating hooks and MCP servers they call stay exempt. The kinds:

- `mcp`: local MCP servers
- `lsp`: language servers
- `hooks`: hook commands
- `plugin`: commands plugins run
- `helper`: Claude Code's helper commands, such as `git`
- `agent`: child Claude Code processes, such as agent teammates

`none` caps every kind, `all-new` caps only Bash, PowerShell, and Monitor commands, and unknown names are ignored.

```bash
export CLAUDE_CODE_TOOL_MEMORY_CGROUP_EXCLUDE=mcp,lsp
```